The `comments` skill in the Regulatory Legal plugin for Claude reviews open NPRM comment periods, logs decisions and tracks deadlines. NPRM stands for notice of proposed rulemaking. The skill is meant for times when an NPRM has a comment window open and the user needs to surface the deadlines or decide whether to file. Its command is:

```
/regulatory-legal:comments
```